**Finance asks: does the Claude API restrict us by dollars or by traffic?**

Both, through two separate mechanisms. A *spend limit* is about money: it sets the maximum monthly cost your organization can incur for API usage. A *rate limit* is about traffic: it sets the maximum number of API requests your organization can make over a defined period of time. Anthropic has these limits on the Claude API to mitigate misuse and to manage capacity. For a budget conversation, the spend limit is the figure your finance team cares about, while the engineers sizing a job's request volume should look at the rate limits.